Tolerant tool-call handling means that a harness, the code that runs a model's tool calls, doesn't treat a near-miss name as a fatal error. It matters for Claude Sonnet 5.5, which occasionally gets the letter case of a declared tool wrong, calling `bash` when the tool is `Bash`. The same model can also send a known parameter under a name that differs slightly from the declared one.